Trend and seasonality are kept apart by always comparing periods year-over-year or against the same period. Finding the periodic patterns in the first place starts with a look at a plot of the raw time series. Averages by day of week then show whether there is a clear weekly pattern, and averages by month of year show whether there is an annual cycle. This procedure is the seasonality detection method of the statistical-analysis skill, included in the Data Analyst plugin from Anthropic's knowledge-work-plugins repository.